**Ticket: retire the thinking budget and evaluate Claude Opus 5.6**

**Component:** code-summary service, Claude API, model ID `claude-opus-4-6`

**Background**

The service sets `budget_tokens` on every call and never sets effort. `budget_tokens` belongs to extended thinking, the manual mode from earlier models, which is deprecated on Claude Opus 4.6. The model also offers adaptive thinking, where it chooses how much to think and the effort parameter steers that choice. Because we pass no effort value, our calls get the Claude API default for Claude Opus 4.6, which is `high`.

**Timing**

The model is still available. Claude Opus 4.6 came out on February 5, 2026, holds the status Active (legacy), and will not be retired sooner than February 5, 2027. Anthropic's advice is to consider migrating to the current Opus model, Claude Opus 5.6.

**What the move would change**

- Base input price falls from $5 to $4 per million tokens, and output from $25 to $20.
- The reliable knowledge cutoff advances from May 2025 to October 2026.
- The default effort on the Claude API becomes `medium` instead of `high`.
- The 1M-token context window and the 128K max output stay as they are.

**Tasks**

1. Switch the Claude Opus 4.6 calls from extended thinking to adaptive thinking.
2. Choose an effort level on purpose and record it in configuration, so that a model swap does not change it through a different default.
3. Run the sample set on Claude Opus 5.6 and compare the summaries.
4. If another model is proposed, check its row in Anthropic's model comparison table first. A model shown without a default effort value does not support the parameter, and task 2 would not apply to it.